**Asking for a per-customer credentials form**

Elena leads integrations at a veterinary-clinic software company. She wants each clinic's administrator to enter their own OAuth client when adding the company's Claude connector, and she needs to know how to get that started.

This flow is `custom_connection`, or credentials entered at connection time, and a developer requests it by emailing `mcp-review@anthropic.com`. Elena's email states:

* Which fields she needs. The form can show **OAuth client ID**, **OAuth client secret** and, for a listing with a URL pattern, **Server URL**.
* Whether each field is required.
* The page each one should link to.

Each clinic must be able to create an OAuth client in her product. The type works with a Universal URL or a URL pattern, but not with Multiple URLs.